Counting Datadog logs per service, or averaging `@duration` across them, means aggregating logs by facet. Twelve functions are available: the percentiles `pc75`, `pc90`, `pc95`, `pc98` and `pc99`, plus `median`, `min`, `max`, `sum`, `avg`, `cardinality` and `count`. A request selects logs with `filter`, names the calculation in `compute` and sets the buckets in `group_by`. The datadog-api skill in Anthropic's claude-tag-plugins repository gives the endpoint for this as `POST /api/v2/logs/analytics/aggregate`.